# Glossary: the parts of a Claude Sonnet 5.5 reply

These terms describe Claude API responses from Claude Sonnet 5.5.

**First content block.** It may be text or `thinking`, so code reads blocks by type. With adaptive thinking, a leading `thinking` block has an empty `thinking` field under the default `display: "omitted"`. With `thinking: {"type": "between_tools"}`, the setting without up-front thinking, the leading block can be a progress update.

**Progress-update block.** Under `between_tools`, this is a `thinking` block that summarizes a note written between tool calls, when the note runs longer than a sentence or two. Passing it back unchanged in the assistant turn gives the model the full note.

**Working in the text.** When JSON is requested only in the prompt, Claude Sonnet 5.5 often solves the problem in the visible reply and ends with JSON that is usually right. Parsers that expect pure JSON fail. One remedy is parsing the last JSON value. Another is `xhigh` effort with adaptive thinking, which nearly always yields JSON alone for about the same total output tokens as `high`.

**Last run.** For an answer made of several JSON values in a row, such as one record on each line, this is the final group of values separated only by spaces, commas or line breaks. It is the part to keep.

**Field check.** After extraction, the client confirms that the expected fields exist and retries once if they don't. In testing, last-value parsing done this way made nearly every response usable without changing accuracy.

**Split request.** One call gets the answer and a second gets the JSON. Testing showed high accuracy and JSON compliance, with very high cost and latency.